An advertiser checking on streaming TV results might want to know how last week's campaigns performed and what is driving CPA (cost per acquisition). Other useful checks are which channels and creatives bring in the most purchases, and which campaigns have had no spend in the last 7 days. These are the sample reporting questions for Claude offered by Vibe.co, the self-serve streaming TV platform, in its Claude marketplace listing.